**`echo $SHELL` before setting a Claude Code default model**

`echo $SHELL` prints your shell type, and running it is the first step in setting a default model for Claude Code terminal sessions. An output of `/bin/zsh` means you are using zsh, the macOS default. An output of `/bin/bash` means you are using bash, the Linux default. The result tells you which shell config file should receive the `ANTHROPIC_MODEL` setting.

```bash
echo $SHELL
```